**Q: My guess is that students use a professor's AI twin about as much as they'd use any ordinary chatbot. Did Praxis AI find that too?**

No, the reported gap was large. Anthropic's case study on Praxis AI says that 75% of students regularly interacted with Praxis's professor digital twins, the virtual teaching assistants that the company builds with Claude in Amazon Bedrock. The comparison figure for generic AI tools or chatbots was 14%. Both percentages describe student engagement as reported in that case study, so they reflect Praxis's results in higher education.